**Can I count `cmek_preserve` events as "times a person at Anthropic made a decision about our content"?**

That count would be unreliable. A `cmek_preserve` event, which Access Transparency writes to the Compliance API Activity Feed when Anthropic keeps content beyond the standard retention window, can be initiated by a human reviewer or by an automated safety pipeline. The event gets written in both cases.

What it establishes is that the content's retention state changed, independent of who changed it. Preservation ordinarily follows human review, so a person is involved in the usual case, but you can't assume that for every event. For human views of your covered content, look at `anthropic_access` events, which record human access only.